**Forum answer: "Where is the tool runner in the Rust SDK?"**

> I'm building a Claude agent in Rust with tools, an MCP server and a second model for refusals. I can't find a tool runner anywhere in the `anthropic` crate. Is my install broken?

Your install is probably fine. The Rust SDK, currently in beta, doesn't include a tool runner, and it also omits the other two helpers your design would reach for.

For **tools**, the substitute is a manual tool-use loop that your program owns.

For the **MCP server**, there are no MCP helpers. You have two routes: the MCP connector, or declaring the server's tools as your own tools.

For **refusals**, no fallback middleware exists on the client. Use server-side `fallbacks`. Check first that the platform you deploy on offers it. Where it doesn't, your application has to notice the refusal and retry on the fallback model itself. A refusal shows up as `Some(StopReason::Refusal)` in `message.stop_reason`.

To confirm what your version does contain, look in the installed crate below `~/.cargo/registry/src/`. You will find the full method list in `api.md` and runnable, complete programs in `examples/`. Anything further, timeouts for instance, is at `https://platform.claude.com/docs/en/cli-sdks-libraries/sdks/rust.md`.

Re-check those files when you upgrade. Beta status means the interface can shift between minor releases, 0.1 to 0.2 being the kind of step that may do it.